`CHARACTER_LIMIT = 25_000` caps the text returned by the search tool `example_search_users` in the mcp-builder skill's example for MCP (Model Context Protocol) TypeScript SDK v2, from Anthropic. While more than one user remains and the text is too long, the list is halved and re-rendered, so `next_offset` points at the first user left out. JSON mode returns the page as `structuredContent` plus its JSON text. Markdown mode returns only text, and suggests a shorter or different query when nothing matches.

```typescript
let users = data.users;
let result = render(users);
while (users.length > 1 && result.text.length > CHARACTER_LIMIT) {
  users = users.slice(0, Math.ceil(users.length / 2));
  result = render(users);
}
```